A company already calls its internal Model Context Protocol (MCP) servers from the Messages API through a Claude Platform tunnel (research preview), and now employees want the same servers in claude.ai. The existing tunnel does not handle that case. The company needs a second, separate setup, one that comes with its own security model and its own network requirements: an MCP tunnel in Claude Enterprise.